Standard HTTP is lopsided in who can start a conversation. A client can easily initiate a request because the server has a known URL, and the server can easily respond. A server cannot easily initiate a request to a client, since clients have no known URL, and responses from client back to server become problematic as well. This applies to all HTTP requests, not just the Model Context Protocol (MCP), and it explains why some MCP features are hard to implement over plain HTTP.